`resources.memory_store.access` is an optional String in the `anthropic_beta_deployment` resource of the Anthropic Terraform provider. It sets the access mode for the memory store mounted for the deployment's agent and has two available values, "read_write" and "read_only". The default is `read_write`. Choosing `read_only` mounts the store as a read-only filesystem.

```terraform
memory_store = {
  memory_store_id = "memstore_..."
  access          = "read_only"
}
```